A warehouse inventory agent fails now and then with a 400 error. The logs show a pattern: a stock notice arrived just after Claude asked to call a tool, and the harness inserted it as a `role: "system"` message before the tool's output was added.

The Claude Messages API rejects that order. A mid-conversation system message with content returns a 400 error in any disallowed position, and the gap between an `assistant` `tool_use` block and the `tool_result` answering it is one. The message must follow a `user` turn (or an `assistant` turn ending in a server tool result), then end `messages` or precede an `assistant` turn. The harness queues the notice until the result is in:

```json
[
  { "role": "user", "content": [
    { "type": "tool_result", "tool_use_id": "toolu_01", "content": "40 units" }
  ] },
  { "role": "system", "content": "Aisle 7 is now closed for restocking." }
]
```